**Does every workspace get to use our AWS KMS key by default?**

*We set up our own AWS KMS key for Claude Platform. I assumed it only works for the workspace we had in mind. Is that right?*

Not with the standard policy. For customer-managed encryption keys (CMEK) on Claude Platform, the AWS KMS key policy from setup allows every workspace in your Anthropic organization to use the key. If you want a narrower scope, you can add an optional condition to the key policy that names the workspaces permitted to use it. Once that condition is in place, any workspace missing from the list can't use the key. If organization-wide use suits you, the setup policy already gives you that, and the extra condition isn't required.